**Q: If I just type "dedupe" or "this data is messy", that's enough to bring up the clean-data-xls skill, right?**

Yes, both are among its listed trigger phrases. The clean-data-xls skill, part of the financial-analysis plugin in Anthropic's anthropics/financial-services repository, says it triggers on "clean this data", "clean up this sheet", "normalize this data", "fix formatting", "dedupe", "standardize this column" and "this data is messy". Its description also states the situation it is meant for: spreadsheet data that is messy, inconsistent, or needs prep before analysis. A sheet with uneven formatting that has to be put in order before anyone analyzes it is the case the skill was written to handle.